**How the cert-renew job signs a certificate**

The cert-renew job, a CronJob that Anthropic's Helm chart deploys for Claude Platform MCP tunnels (research preview) under programmatic access, performs renewal locally. It signs a fresh server certificate with the certificate authority already stored in the Kubernetes Secret and makes no API calls. The only permissions it needs are the Kubernetes RBAC that the chart grants. Afterward the proxy hot-reloads the certificate from the Secret mount, so the Deployment does not need a restart.